**Is there a way to handle my Redo store's returns from inside Claude?**

Yes. Redo is a plugin listed on the Claude marketplace, and its listing describes it this way: "Manage returns, analytics and the rest of your Redo store from Claude." It is meant for Redo merchants. Returns and analytics are the two areas that the listing names outright, and each has its own skill in the plugin: redo-process-return for acting on returns and redo-analytics for numbers about the store. The marketplace page for Redo has an "Add to Claude" link, which opens in a new tab.